On a research lab's software team, Oluwaseun keeps a wiki page asking colleagues not to let Claude Code run `curl` or `sudo` and to keep it away from the project's `.env` file. New joiners rarely read it.

If the lab is on Claude Enterprise, an admin can turn those requests into deny rules in Claude Code's managed settings, the centrally set `managed-settings.json` rules that Enterprise exposes in a native UI. Rules that block specific bash commands look like this:

```
Bash(curl:*)
Bash(sudo:*)
```

Rules that prevent access to sensitive files look like this:

```
Read(.env)
Read(./secrets/**)
```

Claude Console/API has no native UI for such rules, so a Console team would push the settings to developer machines with MDM (Jamf, Intune) or config management (Ansible, Puppet).